Browser sign-in and a helper script are both alternatives to entering a key for the Claude API in Claude Desktop on 3P, and either one is chosen by changing Credential kind (`inferenceCredentialKind`). An administrator who supplies the key itself enters it as a string, somewhere other than the Admin Console, where this setting is unavailable. The field dates from version 1.8089.0, is named "Claude API key" in the app, and uses the key `inferenceAnthropicApiKey`.